**Q: Someone told me that mentioning the clock to Claude speeds up agent runs. Sounds like folklore. Is there anything to it?**

There is measured support for it. The technique has two parts: tell the model that time matters, and show it how much time has elapsed. Anthropic's published runs that did this finished sooner and cost less per task, at the price of a small drop in score.

Because of that score cost, it counts as a tradeoff and is meant for cases where wall-clock time matters. Validate it on your own workload's eval before keeping it. In the Claude API, deliver the elapsed time as a new message appended after the newest user message, and leave `system` unchanged. Anthropic's Cost Optimization page has the recipe and figures.